**Scanners always flag things our deployment setup already protects against. Is there a way to tell Claude Security about that stuff?**

Yes, through the knowledge base that each Claude Security project has as of Anthropic's October 21, 2026 release. The knowledge base is a place where your team describes how its code is deployed, which security policies apply, and anything a new security engineer on the team would need to know. Anthropic notes that every environment has controls a scanner can't see from the code alone, and that teams wanted a way to tell Claude Security about them. The context you add helps Claude Security skip risks that your environment already handles.